The concept-map template in the Playground plugin's playground skill covers arranging, filtering and resetting a map with three kinds of control. Nodes are arranged by dragging them on the canvas, so that the spatial layout reflects the user's mental model. Each node has a toggle or checkbox that hides or shows the concept. Action buttons provide force-directed auto-layout, clear edges and reset.